**Do token counting and batches follow the new Claude API message rules?**

A developer who has fixed direct `POST /v1/messages` calls for a Claude API upgrade may still have token counting calls and batch jobs to review. Both fall under the same Messages API breaking changes of API version `2026-10-21`. For batches, what matters is the version used at creation: when a Message Batch is created with `2026-10-21`, every request in it is subject to the new rules, such as the 400 error for a `document` block placed directly in an `assistant` message.